`thinking.block_binding` is a beta Claude Messages API object (header `thinking-binding-controls-2026-08-01`) with two edge cases. On a model that lacks preserved thinking it is a no-op, though drops from the model check are still reported; that separate check decides whether the current model can read a thinking block at all. When the thinking type is `"disabled"`, including `block_binding` returns a 400 regardless of model.